When a Claude API key has been disabled and needs to work again, the goal is to return its `status` to `active`. First check what kind of key it is. Archived keys and expired keys can't be brought back, and a disabled Admin API key has to be switched on in the Console. For other disabled keys, the call to make is Enable API Key: send a POST request to `/v1/organizations/api_keys/{api_key_id}/enable` with the key's ID in the path.